**Q: What am I agreeing to when I put a connector in Claude's directory? Do my obligations end once it's listed?**

They continue after listing. All servers in the Connectors Directory must comply with two documents: the Anthropic Software Directory Terms and the Anthropic Software Directory Policy, both published on support.claude.com.

By submitting a connector, you also agree to three things:

- Maintain your connector's security and functionality.
- Respond to security issues promptly.
- Provide accurate descriptions and documentation.

These commitments come on top of the fixed set of security, annotation, authentication, privacy and documentation requirements that every MCP connector in the directory meets. Read both documents before you submit through the developer portal at claude.ai/directory/manage.